Quick recognition followed by adoption is how one engineer characterized his company's first encounter with Claude Code, Anthropic's agentic coding tool for the terminal. He said that once the teams discovered it, they "immediately recognized its potential and integrated it into our workflows." The speaker was Austin Ray, a Senior Software Engineer at Ramp, and the remark appears in Anthropic's article on optimizing code performance, published October 6, 2025.